A 400 response from the Claude API reading `role 'system' is not supported on this model` means the request put a `{"role": "system", ...}` entry in its `messages` list and the chosen model does not accept one. Before sending operator instructions that way, make sure the `model` value supports the feature involved, which is gated by model and named mid-conversation system messages.